Forms in Hannah's insurance-quoting prototype keep coming back half empty, and she has one afternoon to decide what to fix first. Anthropic's May 2026 guide to computer and browser use with Claude points her to click accuracy, which it calls the foundation of any computer use integration. Its reasoning is that when clicks don't land where they should, nothing downstream works: forms don't get filled, buttons don't get pressed and workflows fail. The guide, which covers the Claude 4.6 family (Opus 4.6, Sonnet 4.6, Haiku 4.5) and Opus 4.7, names the single highest-impact optimization as pre-downscaling, meaning shrinking each screenshot in her own code before sending it to the API. Anthropic describes it as one of the simplest changes too, which makes it a sensible use of Hannah's afternoon.